**I inherited an RPG Maker game from a friend, and there's one map I can't make sense of. Can Claude give me a tour of just that map?**

With oasis-b's Living World Kit Lite for RPG Maker plugin, the command for this is `/explain-map`. It walks through a single map of the RPG Maker project and covers the map's events, its exits and what happens where. Its scope is one map. A different command in the same plugin, `/world-map`, handles the wider view by drawing every map in the game and how they connect. The plugin's listing in the Claude marketplace names MV and MZ as the RPG Maker versions it works with.